**Q: A colleague says the MCP connector is beta only on the cloud platforms and stable on the first-party API. True?**

Your colleague is mistaken. The MCP connector, which lets the Messages API connect to remote Model Context Protocol (MCP) servers without a separate MCP client, has the same status everywhere it is offered:

| Platform | Status |
| --- | --- |
| Claude API | beta |
| Claude Platform on AWS | beta |
| Claude Models on Google Cloud (Anthropic managed) | beta |
| Microsoft Foundry | beta |

The Claude API itself is on that list as beta, so calling it directly doesn't change the feature's status.